**Tool definitions stay cached, new turns need marking**

An agent marks its tool definitions for prompt caching once, when it creates a Claude API message thread (beta), and that mark remains effective through all later turns. The same holds for the system prompt and for any message block ahead of the last. Newly added turns are a separate matter: a mark on the final block of `messages` writes the cache on the request that carries it, so each request needs its own. Skipping one might still give a partial cache read. These marks are `cache_control` breakpoints.